Whether a project reaches Claude through Claude Platform on AWS, the Claude API, Microsoft Foundry (hosted on Anthropic) or Claude Models on Google Cloud (Anthropic managed), it can have Claude invoke its tools from a script in a code execution container. All four platforms list that capability as stable, matching the overall stable status of the feature, programmatic tool calling.